**Q: I'm new to drug trials and drafting with Anthropic's clinical-trial-protocol skill. Am I right that the safety assessment committee itself makes the call on whether an event has to be reported under an IND?**

A: The committee recommends, and the sponsor determines. Under the FDA Draft Guidance "Safety Assessment for IND Safety Reporting," quoted in the protocol template of the clinical-trial-protocol skill in anthropics/healthcare, the committee's primary role should be to review important safety information on a regular basis, with additional reviews as needed. It then makes a recommendation to the sponsor. That recommendation helps the sponsor determine whether an event or group of events meets the criteria for Investigational New Drug (IND) safety reporting.